A marketing operations manager is filling in a vendor sheet and reaches the column for the vendor's role. His team plans to look for new prospects from Claude and to look people up by email address, and he assumes the vendor simply acts on his company's instructions.

With FullEnrich, the Claude marketplace plugin his team chose, that assumption does not hold for these two services. Search and Reverse Email Lookup use professional profile data obtained from data providers. For them, FullEnrich states that it acts as an independent controller and relies on legitimate interests under GDPR, as described in its Privacy Policy at https://fullenrich.com/privacy-policy. This differs from Waterfall Enrichment, where FullEnrich processes lookups on the customer's instructions.

FullEnrich's controller role does not remove the manager's own obligation: customers remain responsible for their own lawful use of the results.